An operations director at a mid-sized firm had seen a few colleagues teach Claude their own repeatable routines, and she wanted to know whether the idea had grown beyond individual tinkering. She had three questions: could it be rolled out centrally, were ready-made versions available, and would the work be locked to one vendor?

Anthropic's announcement of December 18, 2025 addressed all three. It concerned skills, which teach Claude repeatable workflows tailored to how someone works, and it aimed to make them easier to deploy, discover and build. The first update was organization-wide management for admins. The second was a directory of skills built by partners, including Notion, Canva, Figma and Atlassian. The third was an open standard, Agent Skills, published so that skills work across AI platforms.